The `trade-study-report` skill, part of Anthropic's Claude for Manufacturing plugin, turns a trade study matrix into a scored comparison and a decision memo. A trade study is the formal way an engineering team chooses between design options, using weighted criteria and a score for each option on each criterion. The skill runs entirely from a filled-in matrix and pasted figures. It needs no connector and no CAD backend at all.